Different kinds of doubt in a privilege log review get different labels. A factual assertion about a document, a custodian or a date is tagged `[VERIFY]`. A close privilege call, a question of waiver scope or a doctrinal question is tagged `[UNCERTAIN]`. A rule, local variant or authority needed to support a call is tagged `[CITE NEEDED]`. These three markers are set out in the output template of Anthropic's privilege-log-review skill, part of the claude-for-legal litigation-legal plugin.